**An empty lookup doesn't end the investigation**

You searched for a Slack channel by its Slack ID and got no `slch_` ID back. On Enterprise Grid, repeat the lookup with the Grid's ID before concluding anything. Should that also come up empty, you can still learn what applies in the channel by moving one level up: request the channel's workspace with inherited values included. This fallback is part of auditing with the Claude Tag API, which is in beta and open only to Claude Enterprise organizations.